**A Claude Code prompt for a write that leaves the working directories**

A path can sit inside Claude Code's working directories while a symlink sends the actual write to a file outside them. For such a write, the user may see a prompt naming the resolved path where a classifier would otherwise have reviewed the action. That happens in auto mode whenever no allow rule approves the write. The same write also goes without automatic approval in the permission mode called `acceptEdits`.